**A pairing session: adding a periodic access check to an app that uses signing in with Claude**

Ines and Tomás are extending a recipe app that logs people in through signing in with Claude, which is in beta.

**Ines:** I want a job that refreshes tokens to confirm that a person's access hasn't ended. What do we need?

**Tomás:** The `offline_access` scope. It gets us a refresh token, and it creates a sign-in connection between the person and our app. Today we don't request it, so no connection exists. That's why revoking an access token ends only that token and `revoked_connection_ids` comes back empty.

**Ines:** Does the refresh give us another ID token?

**Tomás:** Yes, provided that its scopes include `openid`. The `sub` is unchanged, but `nonce`, `auth_time`, `amr` and `email_verified` are left out. Our validator checks `nonce`, so the refresh path has to skip that step.

**Ines:** If `email_verified` is gone, do we mark everyone as unverified?

**Tomás:** No, its absence on a refresh tells us nothing. With `email` in the refresh's scopes, we get the account's current address. At each sign-in we save the address and whether `email_verified` was included. Afterward we compare them. The same address is treated as it was at sign-in, and a new address counts as unverified.

**Ines:** Suppose the job starts logging `invalid_client`. Is our client assertion broken?

**Tomás:** Possibly, but look at the app's **Permissions** tab too. A refresh can return that error when **Offline access** is off. Once we turn it on again, the refresh tokens that were still valid resume working, so the job shouldn't discard them on that error.